# Worked example: finding the earliest removal of a deprecated MCP feature

A deprecation proposal for a Model Context Protocol (MCP) feature, written as a Specification Enhancement Proposal (SEP), sets a minimum deprecation window: the number of months, twelve or more, for which the feature must remain Deprecated. Suppose a hypothetical SEP chooses twelve months and events unfold like this:

| Month | Event |
| - | - |
| 0 | The deprecation SEP reaches Final |
| 3 | Revision A, carrying the deprecation edits, is released as Current |
| 13 | Revision B is released as Current |
| 18 | Revision C is released as Current |

Counting from month 0 is the error to avoid. The feature becomes Deprecated only when revision A is released as Current, so the clock starts at month 3 and the window elapses at month 15. The earliest removal is the first revision released as Current on or after that point. Revision B arrives two months too soon, which makes revision C the earliest removal. Removal at that point is permitted but not automatic, since a feature may stay Deprecated indefinitely.

The twelve-month floor can be lowered only by expedited removal for an active security risk, meaning a vulnerability with a published advisory or documented in-the-wild exploitation and no in-place mitigation. That requires Core Maintainer approval and still leaves at least ninety days between deprecation and earliest removal.

Now suppose circumstances change at month 8. A new SEP that supersedes the deprecation SEP, documents what changed, and passes the same approval path can restore the feature to Active. Should the feature be deprecated a second time, the months it already spent Deprecated do not count, and the window is measured afresh from the revision in which the new deprecation takes effect.